Two clients of a freelance developer had trouble in the same week. A busy florist's order agent saw hundreds of scattered notification failures among many successes and kept receiving callbacks. A quiet bookkeeping tool failed far fewer, but all of them in a row during a long outage, and was cut off.

The outcome follows from the auto-disable rule for Claude Managed Agents webhooks (beta; Claude API and Claude Platform on AWS). An endpoint is disabled when deliveries fail continuously for a sustained period, with the `disabled_reason` `auto-disabled after sustained delivery failures`. What counts is how long the failure has lasted without interruption, not how many deliveries failed. A single `2xx` response resets the window, which is why the florist's endpoint stayed enabled.

Once the bookkeeping server works again, its endpoint can be re-enabled in Console. Events emitted while it was disabled aren't replayed.